**I have an allow rule for artifact updates, but I'm guessing Claude Code can still prompt me when the artifact is shared with people outside my company. Correct?**

Yes. Claude Code 2.1.323 changed artifact updates to ask first in two cases, and an allow rule does not skip the question in either of them. The first case is when people outside your organization can see the artifact. The second is when Claude can't check who is able to see it. So a prompt can appear even when no outsider is known to have access, simply because the artifact's audience couldn't be verified.